**Comparison: AWS-operated and Anthropic-operated options for developers using Claude on AWS**

One consideration that Anthropic says companies weigh is whether they want AWS or Anthropic to operate the service. The other is who will work with Claude: developers building products or employees doing everyday work. The table compares two developer options and the two offerings that Anthropic announced at AWS re:Invent, Claude Managed Agents for Amazon Bedrock and Claude via AWS AI Factories, which were introduced to widen choice in how customers build agents and where they deploy Claude.

| Option | Operator | Distinguishing point |
|---|---|---|
| Claude on Amazon Bedrock | AWS's own service | It suits customers who want AWS as data processor or inference kept in a supported geography. |
| Claude Platform on AWS | Anthropic | Developers get the full Claude Platform. |
| Claude Managed Agents for Amazon Bedrock | AWS | The service handles an agent's environment and the saving of its progress. |
| Claude via AWS AI Factories | AWS deploys and operates the infrastructure | Claude models run in the customer's own data center. |

A few details add to the rows. Claude on Amazon Bedrock includes select models in AWS GovCloud (US). On Claude Platform on AWS, new features and betas typically appear the same day that they reach the native Claude Platform. The Managed Agents row matters because a team running an agent for hours would usually have to build both an environment to run it and a way to save its progress; in this offering, announced as a public preview, AWS operates the service that covers the two.

A choice of operator need not be permanent or uniform, since customers can combine options as their needs change.